Years ago, someone tuned the randomness settings in a crossword-clue generator to `temperature` 0.7 and `top_p` 0.9, and a shared config has sent them ever since. Pointed at `claude-opus-4-8` through an official OpenAI SDK, the generator now gets a 400 error.

In the Claude API's OpenAI SDK compatibility layer, Claude 4.7 and later models and Claude Mythos Preview return a 400 error for a `temperature` below 1 or a `top_p` other than `0.99`. Either of the generator's values is enough to cause it. The fix is to delete both fields from the request.

Omitting them has a second benefit. Depending on the model, text generated with `temperature` or `top_p` set to something other than the Claude API's default might not carry the text watermark. A product that relies on the watermark should send neither parameter.